**Anthropic PHP SDK 0.18.0 and 0.19.0: authentication, MCP helpers and headers**

Workload Identity Federation, interactive OAuth and auth profiles were added to the client of the Anthropic PHP SDK in version 0.18.0 (2026-05-04). That version also shipped MCP tool helpers and support for setting headers via environment variables. A day later, version 0.19.0 (2026-05-05) allowed a workspace to be targeted for OIDC federation token exchange.